At lunchtime, staff at a print shop chat heavily with their agents about customer proofs, and the quarter-hourly job that reorders the press queue starts late. Sometimes two or three expected runs show up as one.

Self-hosted Claude Managed Agents is prioritizing people here. When every server is busy, a run of a scheduled deployment (an agent started at set times) waits up to 30 minutes so that people's messages go first, and then it starts. If the schedule comes due several times during that wait, it runs only once.

An occasional delay is normal. Because the print shop sees it almost daily, the developer should add capacity: either add a server or raise `scheduler.max_concurrent_turns`.